To treat slow requests differently from other connection trouble, Python code calling the Claude API needs a narrower class than `APIConnectionError`, which the Anthropic Python SDK raises for both an unreachable API and a timeout. The narrower class is the subclass `APITimeoutError`, raised when a request times out. A developer who also wants the lower-level exception behind an `APIConnectionError` finds it in `__cause__`.